# Worked example: four requests to a Claude Enterprise owner about Cowork

An owner on a Claude Enterprise plan is rolling out Claude Cowork and receives four requests.

**1. The design team wants its plugin, and no one else should see it.** On Enterprise plans, admins can override plugin installation preferences for specific groups. The owner auto-installs the plugin for the design group and hides it from everyone else. A style-guide plugin is meant for the whole company, so the owner compares two preferences. **Installed by default** adds it for everyone but lets members turn it off, while **Required** installs it for all members and prevents them from turning it off or removing it. The owner picks **Required**.

**2. The sales team wants to stop approving a connector's write tools in every task.** The owner considers a custom role grant, but the organization setting **Allow "Always allow" for connector tools** is off. Role grants can't override that setting. The two work side by side, and whichever layer is most restrictive wins.

**3. A member asks why tasks start in different modes.** In the Cowork side panel in Chrome, new tasks already start in "Automatically approve," and the setting **Start new tasks in "Automatically approve" mode** applies there now. Outside that side panel, new tasks on Enterprise plans still start in "Manually approve."

**4. An analyst reports that computer use (beta) fails in a task started with the "Cowork" option.** This is expected on Team and Enterprise plans. Computer use works in the new Claude experience, which combines chat and Cowork, once an owner turns it on, and its rollout to organizations is gradual.